**Q: Claude Desktop on 3P, lots of devices, and the help desk keeps getting tickets about the older-servers notice. Can I suppress it centrally?**

Yes, up to a point. In Claude Desktop on third-party (3P), an administrator sets `disableConfigDeprecationWarnings` to `true` in the configuration source that your devices use. That hides the notice "Claude may stop connecting to some older servers" until its last 24 hours. Note the reach of the setting: it also hides the app's other deprecation warnings on the same terms, so each stays hidden until its last 24 hours. The security change behind the notice still applies, and your HTTPS and SSH servers should be ready by January 4, 2027. Claude for Government's admin portal has no setting that hides this notice.